Usually the attribute that differs between a general ledger (GL) entry and its subledger transaction is what caused the reconciliation break. For that reason, the two records are compared on five points: posting date, foreign exchange (FX) rate and date, account mapping, quantity sign and amount sign. This comparison is the third step, the diff, in the break-trace skill of the GL Reconciler agent plugin in Anthropic's Claude for Financial Services repository, `anthropics/financial-services`.